**Q: Escaping cells in the entity-compliance export seems fussy. Is it just a suggestion that Claude can skip?**

A: No. The entity-compliance skill in the corporate-legal plugin of Anthropic's claude-for-legal repository calls its formula injection defense "not optional". The defense neutralizes text from documents, tool results and user pastes, by prefixing the cell with a single quote, so that a spreadsheet does not execute it as a formula.

The skill gives Claude this reasoning: "A spreadsheet your user opens in Excel that triggers a macro or exfiltrates data via DDE is a supply-chain attack on your user." The rule applies before any cell is written in Excel, Sheets or CSV output.